Sam's Mac utility catches one particular login problem by checking for HTTP status 401 and then shows a help screen about the Keychain. After an SDK update, users who hit the problem stopped seeing that screen.

Version 0.3.329 of the Claude Agent SDK for TypeScript changed the error for the case where the macOS Keychain can't save a refreshed login. Two fields are different:

- `error` became `invalid_request`; it was `authentication_failed` before.
- `api_error_status` became `null`; it was 401 before.

Sam's check matched the old values, so it no longer fires for this failure. He updates it to look for `error` equal to `invalid_request` and `api_error_status` equal to `null`, and keeps the old pair only for builds that still use an SDK version before 0.3.329.